**The `metadata` argument at session creation (Python SDK)**

The `metadata` argument of `client.beta.sessions.create` attaches a file reference to a new Claude Managed Agents session (beta) for use with a self-hosted sandbox. It is passed alongside the agent ID and the environment ID:

```python
session = client.beta.sessions.create(
    agent=agent.id,
    environment_id=environment.id,
    metadata={"input_file": "s3://my-bucket/data.csv"},
)
```

Here the key `input_file` maps to an S3 path. The call records the reference only. Anthropic doesn't mount the file, so your spawn script or `--on-work` handler retrieves the session, reads the value, and stages the file.